**Dimension fields in Get Cost Over Time rows**

Each result row from `GET /v1/organizations/analytics/cost_report`, the Claude API's legacy Claude Enterprise cost report, includes eleven dimension fields that say what the cost is broken down by: `claude_tag_category`, `claude_tag_user_id`, `context_window`, `cost_type`, `inference_geo`, `model`, `product`, `rbac_group_id`, `slack_channel_id`, `speed` and `token_type`. A field is null unless its dimension is listed in the `group_by[]` query parameter. Grouping does not guarantee a value; `model`, for instance, can be null for code execution. The key needs `read:analytics`, and new integrations should use `GET /v1/organizations/analytics/cost`.